Hannah, a security architect at a logistics firm, is reading several community proposals for securing Model Context Protocol (MCP) deployments. Each author describes risks with a different vocabulary, so she has started drawing her own map to compare them.

The MCP Security Interest Group does this mapping as shared work. Under threat modeling, it develops and maintains a layered view of MCP attack surfaces that spans five areas: admission and identity, caller governance, runtime behavior, interception and enforcement, and auditability. The purpose is to give individual proposals a common frame of reference. Hannah can place each proposal she reads within those layers, and she can bring her map to the `#security-ig` channel on the MCP Contributors Discord, which anyone may join, to contribute to the group's model instead of maintaining a private one.